A developer at a news organization is building a searchable catalog of exported Artifacts, with a title and publish date for each. His parser fails on empty values and sometimes shows an ID where he expected a title.

When the Compliance API's Download Code Artifact Content endpoint returns a ZIP archive of a version's files (with `multi_file_format=zip`), the index `files.json` includes these fields:

- `artifact_id`: the Artifact ID, as in the request.
- `version_id`: null.
- `title`: the version's title, or that version's ID when no title is kept.
- `created_at`: when the version was published (RFC 3339, UTC), or null when that is not known.
- `files` and `omitted_files`: the files in the archive and the version's files left out.

His catalog should accept a null `version_id`, allow a null `created_at`, and expect `title` to hold an ID at times.